**A colleague told me the Sonatype Guide plugin for Claude Code only flags vulnerable packages and does nothing else. Have I understood that correctly?**

That description covers only one of its three jobs. According to its Claude marketplace listing, Sonatype Guide scans a project's dependencies for known vulnerabilities, and it also recommends secure versions of a package. The third capability is evaluating open-source components, which it does on security, licensing and quality metrics. All three tasks happen without leaving the editor. A developer weighing an npm package, for example, could ask Claude Code through the plugin about the package's licensing and quality as well as its security.